# Annotated response: what `bundle_target_deleted` proves in the Claude Tag API

A successful detach in the Claude Tag API (beta, Claude Enterprise organizations only) returns a short confirmation that is easy to over-read. A Bundle is a named set of access, such as connectors, repositories and plugins. Each attachment of a Bundle to a Slack channel or workspace is a Bundle target. This Python SDK call deletes one target:

```python
client = anthropic.Anthropic()

deleted_target = client.beta.organization.claude_tag.bundles.targets.delete(
    "btgt_011CZkZpBv9yQd6wKhAr8MnU1CZkZwPd5fSj8tMxUr3ZcH",
    bundle_id="capp_011CZkZjLP1cWxj5EtMmdgbq",
)

print(deleted_target.bundle_target_id)
```

```json
{
  "type": "bundle_target_deleted",
  "bundle_target_id": "btgt_011CZkZpBv9yQd6wKhAr8MnU1CZkZwPd5fSj8tMxUr3ZcH",
  "id": "btgt_011CZkZpBv9yQd6wKhAr8MnU1CZkZwPd5fSj8tMxUr3ZcH"
}
```

**Field by field**

- `type` is `bundle_target_deleted`, which names the outcome.
- `bundle_target_id` identifies the attachment that was removed.
- `id` repeats that same `btgt_` value. It is not the Bundle's `capp_` ID.

**What the response establishes.** Exactly one attachment is gone. Claude Tag also tells sessions running in that channel or workspace that their access changed.

**What it does not establish.** None of the three fields describes other attachments. If the same Bundle is attached to the workspace that contains the channel, Claude still has the Bundle's access there, and revoking it takes a further detach. Nor does the response mean that running sessions have let go of everything: they might hold on to the Bundle's plugins and instructions after being notified.